AI Fluency for Scientists (beta), a course on Claude Academy, has learners build three things. One is a workspace where Claude already knows their research, so they can stop explaining it. Another is an agent that finds the new papers in their field and reports to them every week. The last is a five-task benchmark that shows whether a new model is better at their work.